A company whose developers work in the Claude Console might expect to script plugin uploads from that same organization. It cannot, because the endpoints for plugin inventory, versions, installation settings, shares and marketplaces are not offered to Claude Platform (Claude Console) organizations. Turning on HIPAA readiness also rules an organization out. Those endpoints make up the Plugins API, and it serves Claude Enterprise organizations only.